More than 100 security and compliance tools, Splunk and CrowdStrike among them, work with the Compliance API that Anthropic provides for Claude. Together with audit logs, that API is how security teams see the ways Claude is being used in their organization. Those visibility tools, along with encryption of the organization's data in transit and at rest, apply to Claude Enterprise plans.